Source documents, as the clinical-trial-protocol skill in Anthropic's anthropics/healthcare repository defines them, are original records of clinical findings, observations or activities. Examples include medical records, progress notes, lab reports, imaging reports, ECG printouts, device interrogation reports and study-specific worksheets. The skill requires them to be contemporaneous (recorded at the time of the event), original (the first recording of the information), accurate and complete, legible, attributable (signed and dated by the person performing or recording the procedure), and traceable to the participant through an included subject ID.